To make an overnight job feel more responsive, the developer of a real-time captioning startup adds two settings from the live product to its transcript cleanup requests: one that shows Claude's output as it arrives and one that cuts response time. Both come back with validation errors.

The Message Batches API supports neither. `stream: true` is invalid because batch results come back as a single file, not as a stream. The `speed` parameter, which belongs to Fast mode, is invalid because Fast mode tunes synchronous latency, and that doesn't apply to asynchronous batch processing.

The developer strips both settings from the batched requests, polls the batch's status and retrieves the results file when processing has ended. Most batches finish in less than 1 hour. Live captions that need immediate responses stay on ordinary Messages API calls.